Your Anthropic account team is the contact for two outcomes of the setup check for Enterprise Frontier Safeguards (EFS), which is in beta, on Claude Models on Google Cloud (Anthropic managed). The first outcome is that another workspace already sends data to the bucket you selected, so new objects there don't show that your change took effect. The second is that **Cases, transcripts**, under **Data retention** for the workspace on the Claude Console's Workspaces page, is missing or shows something other than your bucket. Either one calls for reaching the account team before any real traffic goes to the workspace.